**Design note: what a Claude Code worktree shares with the main checkout**

A git worktree isolates files and the branch, which keeps parallel Claude Code sessions from colliding. Four things still connect it to the main checkout, whether it came from `--worktree` or from `git worktree add`.

**Git data.** There is one `.git` directory, in the main repository, and git commands in a worktree write to it. With the sandbox on, `git commit` and similar commands succeed in a session at the worktree's root, where `--worktree` begins. Running `claude` in a subdirectory of the worktree makes them fail, by default, with an `index.lock` error.

**Plugins.** In a CLI session, a plugin installed at project scope from the main checkout loads in a worktree of the same repository too, provided the worktree's `.claude/settings.json` enables it.

**Permission approvals.** Answering "Yes, and don't ask again" to a Bash command inside a worktree writes the rule to `.claude/settings.local.json` in the main checkout. The main checkout and all other worktrees of the repository then honor it, and removing the worktree doesn't delete it. On Windows, and in the other cases where Claude Code doesn't use the repository root, the rule remains with that one worktree.

**Untracked skills, agents and commands.** A worktree checkout may lack a `.claude/skills` directory at its root, for instance because the directory is gitignored. Claude Code then loads the project skills from the main checkout. A worktree that has its own `.claude/skills` gets only that copy. `.claude/agents` and `.claude/commands` follow the same read-through rule. For skills, the read-through needs Claude Code v2.1.277 or later.